Two posts a week, with a third added once that pace sticks, is the starting rate Claude suggests to a sample four-tech HVAC shop that has no content calendar on file. The number comes from what the business can sustain, and it is agreed with the owner before any post is drafted. Claude reaches that conversation only after looking for a calendar first and reporting that none exists. This order of steps appears in `okonkwo-campaign.md`, the worked example for the social-content-engine skill in Anthropic's small-business plugin.